**Q: We wrote a `soft_deny` rule for Auto mode in Claude Desktop on 3P, the classifier blocked the command, and then the developer just approved it. What's the point? Should we be using something else?**

Move that rule to `hard_deny`. In Claude Desktop 19.39161.1 or later, after the Auto mode safety classifier blocks a command in a Code session, Claude Code usually asks the user, and the user can allow it. That holds even when your `soft_deny` rule caused the block.

Claude Code doesn't ask about a command that your `hard_deny` rule blocked, so `hard_deny` suits anything a user shouldn't allow after one block. One exception remains: after repeated blocks, Claude Code asks about any blocked call, including those blocked by `hard_deny`.